A Claude Code user who wants to write a custom slash command, define its arguments, configure its YAML frontmatter, reference files, run bash inside it, or make it interactive with AskUserQuestion is asking for help that one skill is described as providing. Requests to add new commands or to organize existing ones fall under the same description. That skill is command-development (version 0.2.0), which Anthropic publishes inside the plugin-dev plugin of its claude-plugins-official repository on GitHub.